After a plugin has been customized, the user should be able to see what Claude learned and where it learned it. Findings are therefore grouped under headings such as "From searching Slack", "From searching documents" and "From your answers". Two MCP lists are always required as well: the MCPs connected during setup, and those still waiting for the user to connect, along with instructions for doing so. This summary format is prescribed by cowork-plugin-customizer, a skill in Anthropic's knowledge-work-plugins repository.